**Which thinking controls are beta when calling Claude through Google Cloud**

Per-message effort, task budgets, thinking titles and thinking progress updates all carry a beta label for developers who reach Anthropic's Claude API through a Google Cloud project. No such label applies to effort itself, to turning off thinking, or to adaptive, extended, interleaved and preserved thinking. Whether a given model supports one of these is a separate matter, answered under **Availability** on the feature's page. This split describes the thinking and effort features of Claude Models on Google Cloud (Anthropic managed).